Anthropic's clinical-trial-protocol skill describes four activities for managing protocol deviations in the preliminary protocols it drafts. Root cause analysis investigates why a deviation happened. Corrective action is implemented to prevent recurrence. Preventive action identifies and addresses potential deviations before they occur. Trend monitoring tracks deviation rates to identify systemic issues. The skill also notes an effect on analysis: major deviations may exclude a participant from the per-protocol (PP) population.